**Distributing Google credentials to Claude Desktop devices as a file**

Anyone who can read a service account key can act as that service account, and the key stays valid as a long-lived secret. That warning applies when an organization distributes a Google credentials JSON file so that Claude Desktop on 3P, version 19.9903.0 or later, can connect to Claude Models on Google Cloud (Anthropic managed), Anthropic's Claude API billed through Google Cloud. The file has to sit at one identical absolute path on every device. The app finds it through **GCP credentials file path**, with **Cloud vendor profile** selected as the **Credential kind**. This approach is the credentials file method.